**Giving the UI time to update after a click**

Certain desktop programs take a moment to react to input. Since your own code executes every call from Claude's computer use tool, your code can also wait before continuing. In Python, follow the click with `time.sleep(wait_time)`, using a value such as `0.5` seconds, and wrap both steps in one function. The practice is called adding an action delay, and the example helper, built on your own `click_at` function, is named `click_and_wait`:

```python
def click_and_wait(x, y, wait_time=0.5):
    click_at(x, y)
    time.sleep(wait_time)
```